**A guided tour of one Claude API request, part by part**

Consider a single request from an IT-operations assistant and ask of each part whether the task needs it inline.

*The tool definitions.* This assistant connects to several MCP servers, which tend to carry schema size past roughly 10K tokens quickly. Beyond that size, tool search pays: setting `defer_loading` on the rarely-used tools means a definition loads only when it's needed. An assistant with a handful of small schemas should skip tool search, since the search step would be overhead.

*The system prompt's opening.* It lists every tool and explains what each one does. The schemas already render into the request, which makes this prose a second copy that inflates the prefix. Delete it.

*The system prompt's body.* A long operations manual follows. When a typical call needs one or two sections, put the manual behind a tool or skill and let the model retrieve those sections on demand. Leave it in place when most calls consult most of it, because a document in the cached prefix costs little. Also leave it when the eval shows failures on cases that turn on rules the model would now have to look for. On the workload in Anthropic's cookbook, wrapping the manual in a tool matched the explicit-breakpoint caching configuration on cost and lost accuracy.

*The user turn.* It holds a full-resolution dashboard screenshot. Images and PDFs are tokenized by pixel area, about one token for each 28×28 patch, whatever they depict. Downscaling beforehand to 1280×720, a safe default, holds the image near 1,200 tokens under the current formula, which the Vision docs can confirm.